"I've described the helper and chosen where it should run, so why is nothing happening?" The question comes from a developer at a sheet-music marketplace who wants uploaded score files checked for missing pages.

In Claude Managed Agents, which is in beta, she has created two pieces of configuration. The agent is the model, system prompt, tools, MCP servers and skills. The environment is the setting for where the work runs. The piece still missing is a session: a running instance of the agent within an environment, which performs a specific task and generates outputs.

Her next step is to launch a session that references both the agent and the environment configuration. She then sends a user message as an event, asking for this batch of scores to be checked, and streams back the results.